At a game studio, an agent triages bug reports, edits config files and files tickets in Linear. The lead engineer insists on seeing every file edit before it happens and is also wondering whether ticket actions will fire unattended. Claude Managed Agents answers both points with the `always_ask` permission policy, which is intended for any tool a person must review before it runs.

For the file changes, the developer puts `always_ask` on the `edit` tool of the prebuilt toolset `agent_toolset_20260401`. The rest of that toolset can stay on `permission_policy: {type: auto}`, where the server runs safe calls, denies high-risk ones and pauses those it cannot judge. For Linear, which is connected through an MCP server, nothing needs changing: `always_ask` is already the default policy for `mcp_toolset`, and the recommendation is to leave it there.